**Installed `ant` (Claude API CLI) via curl. How do I upgrade it, and can I pick an exact version?**

To update a curl installation, run the install command a second time:

```bash
curl -fsSL https://platform.claude.com/install/ant.sh | sh
```

An exact version is possible too. Choose one from the GitHub releases page at github.com/anthropics/anthropic-cli/releases and add it to the end of the command after `sh -s`. This installs version 2.24.0:

```bash
curl -fsSL https://platform.claude.com/install/ant.sh | sh -s 2.24.0
```

Afterwards, `ant --version` lets you check the installation you ended up with.